**Worked example: a headphone hook from request to print in Claude 3D Builds**

Dana has a Pro plan and uses Claude on the web. Claude 3D Builds, the artifact type for designing physical objects, is in beta on Pro, Max, and Ultra plans. Dana could begin from the sidebar on the web or in Claude Desktop by hovering over Your library or Artifacts, clicking "+," and picking "3D Builds" (sometimes found under "More"). She starts in a chat instead:

> "Use 3D Builds to design a headphone hook that clips onto a 25 mm desk. I'll print it in PLA."

When the model appears, she wants a more rounded tip. She clicks "Change," circles the tip, and describes the rounder shape. For the length of the hook she has a specific number in mind, so she opens Parts, chooses the part, and types the new value. Had she wanted to draw a shape herself, "Edit by hand" was available, and any of these changes could also be requested in the chat.

Next she opens Try it, a view that comes with new designs and lets her interact with the hook in a scene with simulated physics. She treats the result as an estimate, because a design that passes a simulation can still fail. Anything that could hurt someone if it fails calls for review by a qualified person.

To print, she opens Build it. The print bed isn't showing, so she clicks "Parts," then "View bed." She chooses her printer and clicks "Download 3MF." She opens that file in her printer's slicer, the software that prepares a model for printing, checks the settings, and turns on supports if the design needs them.